A game studio's dialogue-generation service gets Idira tokens without trouble inside the office network. The developer wants evidence that Anthropic, outside that network, can reach the keys behind those tokens.

For Workload Identity Federation with Idira Secure Workload Access (SWA), the check is whether Anthropic can fetch the trust domain's public keys. Request the OpenID Connect discovery document at the trust domain's `oidc_discovery_url`, from outside your network and with no credentials:

```bash
curl -sS "https://acme.secretsmgr.cyberark.cloud/api/swa/trust-domains/prod.example.com/.well-known/openid-configuration"
```

Here `acme` stands for the tenant subdomain and `prod.example.com` for the trust domain. Confirm that `issuer` in the response exactly matches the issuer URL, which is the discovery URL without `/.well-known/openid-configuration`. Next, request the URL in `jwks_uri` and confirm that `keys` isn't empty. If either request fails, look into whether Anthropic can reach the issuer.